Which agent runs, in which environment, with async tools enabled, and under what title: a Java request that starts a Claude Managed Agents (beta) session can state each of these with its own method.

```java
var session = client.beta().sessions().create(SessionCreateParams.builder()
    .agent(BetaManagedAgentsAgentParams.builder()
        .id(agent.id())
        .version(agent.version())
        .build())
    .environmentId(environment.id())
    .asyncTools(BetaManagedAgentsSessionAsyncToolsEnabledParams.builder().build())
    .title("Auth module review")
    .build());
```

In that order the methods are `.agent(...)`, `.environmentId(...)`, `.asyncTools(...)` and `.title(...)`, and all of them belong to the builder of `SessionCreateParams`.